Not every combination of Claude model and effort level needs to be tested to be rejected. If the listed prices already show that a configuration cannot come out cheaper, running the eval on it would spend money to learn something calculable. Working this out ahead of any spending is paper arithmetic with the rate card, and it can remove entire configurations from a cost search with zero runs.